**`claude-opus-5-6` through `claude-opus-4-6` on Agent Platform**

`claude-opus-5-6` identifies Claude Opus 5.6 on Claude Models on Google Cloud (Google managed), the offering that Google runs as part of Agent Platform. Five more current Opus models follow the same pattern, with no date attached:

| ID | Model |
| --- | --- |
| `claude-opus-5-5` | Claude Opus 5.5 |
| `claude-opus-5` | Claude Opus 5 |
| `claude-opus-4-8` | Claude Opus 4.8 |
| `claude-opus-4-7` | Claude Opus 4.7 |
| `claude-opus-4-6` | Claude Opus 4.6 |

Calling Claude Opus 5.6 requires a project with data sharing turned on or zero data retention approved for that model. Without either, requests return a 403 error.